Lucía keeps a spreadsheet of her organization's MCP tunnels and fills it in by hand from whatever colleagues tell her. An existing internal script already looks tunnels up by ID, and she wants to know which columns its response could fill.

That script calls `GET /v1/organizations/tunnels/{tunnel_id}`, the Get Tunnel endpoint of Anthropic's Admin API, which is in beta and deprecated. A successful call returns a `BetaOrganizationTunnel` object. The example 200 response has seven fields: `id`, `archived_at`, `created_at`, `display_name`, `domain`, `type` and `workspace_id`. Lucía can give each of these a column and copy the values from the JSON body.

She should treat this as a stopgap. The endpoint works for existing integrations during a migration window, with the `mcp-tunnels-2026-05-19` beta header and the `org:manage_tunnels` scope, and it will then be removed. New integrations should use `/v1/tunnels` on the Claude API.